The weekly-brief command in the partner-built Common Room plugin, part of Anthropic's knowledge-work-plugins repository, accepts one optional argument: a date range. Whatever range the user supplies reaches the command's instructions through `$ARGUMENTS`. When no range is supplied, the briefing covers the next 7 days. The frontmatter announces both the argument and its default:

```yaml
argument-hint: [date range, defaults to next 7 days]
```